**Website Redesign & Landing Page Design: An Overview of the Plugin**

Website Redesign & Landing Page Design is a plugin listed in the Claude marketplace on claude.com. Its listing summarizes the job in one line: "Website redesign and landing page design from a link." The starting material is therefore a web address, and the result is a new design for a page.

The listing describes the process in two stages. First, Claude looks at the user's page in a real browser. Then it builds a new version that uses the user's own photos, prices and colors. The work is delivered as a finished HTML page.

Two components come with the plugin. One is named Pagespool for Website Screenshots, and it connects to api.pagespool.com. The other is named website-redesign, and its description covers website redesign and landing page design.

The description of website-redesign names three kinds of work:

1. A new version of someone's homepage or online shop.
2. A landing page for a business.
3. A website like one that the person links.

The first kind reworks a site that the person already has, the second produces a page for a business, and the third takes a linked site as the model to resemble. The marketplace page carries an "Add to Claude" button for the plugin.